When a multiagent harness on the Claude API may restart, or when writers on several machines record to its journal at once, it needs storage built for both conditions. The orchestration mode example, a small demonstration of default fan-out to parallel subagents, journals to a JSON file on the local machine. Swapping that file for a restart-proof store that tolerates concurrent cross-machine writes is known as durable journaling, a typical step toward real workloads.